A brewery group runs its tasting-note writer in two regions, and each region has its own workload identity domain. The developer registered one of them with Anthropic and hoped that both regions could share that entry.

They can't. In Idira Secure Workload Access (SWA), the SPIFFE implementation in Idira's Secrets Manager, every trust domain has its own issuer URL and signs its JWT-SVIDs (short-lived tokens that carry a workload's SPIFFE ID) with its own keys. Workload Identity Federation, which exchanges those tokens for Claude API access tokens, therefore needs one federation issuer for each trust domain.

The developer requests the second trust domain from the Secrets Manager API, reads `jwt.discovery_endpoints.oidc_discovery_url`, removes `/.well-known/openid-configuration` from the end, and registers the result as a second federation issuer. A third trust domain would get a third issuer.